**I run Claude Code in Emacs `eat` and it flickers. I read that fullscreen mode is the only cure, but I like my normal scrollback. Am I stuck?**

You're not. Fullscreen rendering is one cure, but Claude Code has a narrower one for terminals that support synchronized output without being auto-detected, and Emacs `eat` is such a terminal. Set this environment variable:

```bash
CLAUDE_CODE_FORCE_SYNC_OUTPUT=1 claude
```

It stops the flicker and leaves you on your current renderer. Two conditions apply: flicker must be your only display problem, and the terminal must support synchronized output. If the scroll position also jumps while Claude is working, run `/tui fullscreen` instead.